A business intelligence engineer at a haircare brand is writing an internal guide and wants the exact names of the question and lookup tools her colleagues get when they bring shared purchase data into Claude.

The listing for the Subtotal: For Brands plugin names its tools. Those for asking, getting and listing include:

```
ask
get_account
get_connection
get_connection_activity
get_data_model
get_flow
get_metric
get_product
get_purchase
get_retailers
get_usage
list_connection_purchases
list_connections
list_flow_actions
list_flow_activity
```

The plugin works with verified purchase history that consumers choose to share through Subtotal from retailer accounts such as Amazon, Walmart and Target. It supports questions about purchases, items, brands, retailers and connections, opening a single purchase, and viewing a connection's activity history. Her guide can add that, according to the listing, queries are read-only, with limits on rows, response size and run time.